**New to Claude Code plugins here. One from our company marketplace now has an item under Errors in `/plugin` that lists some command. What am I supposed to do with it?**

That entry appears when the marketplace maintainer changed the command or `mode` of a plugin's `command` source and your copy of the marketplace has picked up the edit. It shows two things: the new command, and the `claude plugin update` command you need. Copy that update command and run it in a terminal. Claude Code then displays the new command and asks whether you accept it. Until you update, the command's once-per-session background run stays stopped for you.